An aquarium's review service returns errors on certain Claude actions. The developer finds that her schema demands five descriptive fields per tool, yet some requests describe a tool with just this:

```json
{"type": "client"}
```

Nothing is missing. In Inference hooks, where Anthropic asks a Claude Enterprise organization's AI security server to allow or deny tool calls, that is a complete `tool_info` value. `type` is the only field found on every tool. Fields that don't apply or aren't known, such as `tool_type`, `toolset_name` or `origin`, are omitted and never sent as `null`, so her schema should mark them optional.

`type` shouldn't be a closed list either. Besides `"platform"`, `"application"`, `"third_party"` and `"client"`, new values might appear. For one it doesn't recognize, the server answers with a verdict instead of an error and doesn't expect any other field alongside it.